# The two connections of a webhook channel

A Claude Code channel is an MCP server that runs on the same machine as Claude Code and pushes outside events into a session. Channels are in research preview, and Team and Enterprise organizations must opt in explicitly. A webhook channel holds two connections at once: a stdio link to Claude Code and an HTTP port for external systems. The two-way TypeScript script `webhook.ts` shows both.

The file opens with `#!/usr/bin/env bun`, marking it as a Bun script, and its imports serve the stdio side.

| Import | Module |
| :- | :- |
| `Server` | `@modelcontextprotocol/sdk/server/index.js` |
| `StdioServerTransport` | `@modelcontextprotocol/sdk/server/stdio.js` |
| `ListToolsRequestSchema`, `CallToolRequestSchema` | `@modelcontextprotocol/sdk/types.js` |

The two schemas are used to register handlers for listing and calling the reply tool that makes the channel two-way.

The HTTP side comes from `Bun.serve`:

```ts
Bun.serve({
  port: 8788,
  hostname: '127.0.0.1',
  idleTimeout: 0,  // don't close idle SSE streams
  async fetch(req) {
    // checks and routes go here
  },
})
```

The script delivers Claude's replies over Server-Sent Events (SSE), a stream that may sit quiet between messages. Setting `idleTimeout` to `0` keeps such a stream from being closed for inactivity.

The `hostname` value limits exposure without removing it. With the listener bound to `127.0.0.1`, no other machine can connect, yet a page loaded in a browser on that same machine still can. For this reason the `fetch` function should begin by checking the `Host` and `Origin` headers, and it should turn away non-POST requests before any content is passed to Claude. The SSE route, `GET /events`, is the one non-POST route the script serves, and it only streams replies outward.